**Q: We'd rather serve Claude Desktop's config ourselves, either from a bootstrap server or an in-house tool. What can go wrong?**

For Claude Desktop on 3P (third-party provider), a bootstrap server is something you host and run. If it's unreachable when the app launches, the app has no inference provider until the server recovers. Run it across multiple replicas or regions for that reason.

Building your own delivery tool means you also maintain and version it. Watch where it writes, too: if the tool puts settings in the local configuration file, users can edit those settings. Whichever you choose, deliver your main configuration one way per device.